**Kubernetes as the top hosting tier for a Claude Agent SDK agent**

Kubernetes, tier 3, is the last step in the ladder of hosts (Docker, then Modal, then Kubernetes) that the Claude Cookbook notebook "Hosting your agent" lays out for a Python Claude Agent SDK agent. The two lower tiers each have conditions for moving up, but this one has no tier above it. Once there, the work is tuning rather than migrating, and it covers autoscaling, multi-region routing and durable session stores.